A freelance software writer named Dev has three chores this week: confirm a claim in a draft article, compare what rival vendors charge, and make sure the code samples in a tutorial match the vendor's current documentation. The marketplace listing for the Parallel plugin for Claude suggests uses that line up with all three. It proposes finding sources for a fact check or a competitor analysis, which fits the draft article. It proposes using Parallel as a web scraper for data extraction from pricing pages, which fits the vendor comparison. It also proposes fact-checking code examples against API docs, which fits the tutorial. These are the listing's own suggested uses for a plugin that it describes as web search, web research and web scraping for public pages.